Lucía, a bootcamp student, wants a small script that asks Claude for help choosing a mobile app stack, takes her keyboard replies, and prints the recommendation at the end.

The Claude Agent SDK for TypeScript needs little scaffolding for this. `query` and the `PermissionResult` type come from `@anthropic-ai/claude-agent-sdk`, and `readline/promises` reads terminal input.

```typescript
import { query } from "@anthropic-ai/claude-agent-sdk";
import type { PermissionResult } from "@anthropic-ai/claude-agent-sdk";
import * as readline from "readline/promises";

async function prompt(question: string): Promise<string> {
  const rl = readline.createInterface({ input: process.stdin, output: process.stdout });
  const answer = await rl.question(question);
  rl.close();
  return answer;
}
```

`PermissionResult` types what her handler for `AskUserQuestion`, Claude's clarifying-question tool, returns through the `canUseTool` callback. Inside the `for await (const message of query(...))` loop, one line prints the final output:

```typescript
if ("result" in message) console.log(message.result);
```

She can save the script as `ask.ts` and run it with `npx tsx ask.ts`.